Signy Roland, AVP of AI Transformation at the healthcare software company League, told Anthropic that League ran no evaluation of Claude against the tools it was already using. After Opus 4.5 came out in December, she said, the company realized it needed to have it and was willing to commit to a minimum spend. League blew through that minimum very quickly, and the remaining task was getting Claude into people's hands and making sure they used it.